**Should our team wiki keep its own table of `ant` resources?**

*I'm putting together onboarding notes for people who will use the `ant` CLI with the Claude API. I started typing out every resource by hand, and it feels like the wrong approach.*

A hand-made table isn't needed, because two lists already exist. The Claude API reference documents every API resource that `ant` exposes, so link to it for reading. For a list on the newcomer's own machine, give them this command:

```bash
ant --help
```

It prints the full resource list in the terminal. Add a note that resources in beta, including agents, sessions, deployments and environments, sit under the `beta:` prefix, as in `ant beta:agents retrieve`.